Some teachers will already have verified for Claude for Teachers on their school or district's domain by the time an administrator sets the organization up with Anthropic and connects its email domain. Those teachers move into the account that the school or district manages centrally. The feature that carries out this move is called domain capture.